An operations director sees skilled staff spending their days sorting user comments, with little time left to do anything about them. She wants to know what a company gains when much of that sorting is automated.

Anthropic's Claude Enterprise case study on Sourcegraph, a code intelligence company, reports two gains. First, automating much of Sourcegraph's feedback process with Claude freed employees to focus on high-value tasks and to take action on insights quickly, which increased overall productivity. Second, Claude created a feedback loop between community input and product development, a cycle that the study says keeps Sourcegraph's products evolving in line with user needs and expectations. Sourcegraph got there by integrating Claude into its feedback analysis workflow, which included weekly community feedback reports that Claude generated for the product team.